Failed patches are costly at a company that makes elevator-dispatch software, since a senior engineer has to untangle each one. The team lead asks which single setup solves the most coding tasks, price aside.

On Anthropic's internal agentic-coding benchmark, 370 repository tasks graded by each repository's own tests, the top reported score belongs to Claude Fable 5.2, the frontier model, running alone. At `high` effort, its default on the Messages API, it scored 93.5% for $5.39 USD per attempt. Effort is the per-request level that exchanges cost for intelligence.

The comparison point is Claude Opus 5.5 alone at `xhigh` effort, which solved 91.1% of attempts for $4.11 USD each. The 2.4-point gap costs $1.28 USD more per attempt. Both figures come from one attempt per task, so the lead should run both configurations on the team's own tickets before committing.